The `model` string is the first thing to edit when Python code migrates from Claude Fable 5.1 to Claude Fable 5.2 on the Claude API:

```python
model = "claude-fable-5-1"  # Before
model = "claude-fable-5-2"  # After
```

Changing it starts the migration without finishing it. Five reviews remain: whether the code edits conversation history, whether routers or fallbacks switch models, whether computer use still declares `computer_20251124` outside Amazon Bedrock, whether an advisor tool points at a permitted advisor model, and whether evals have been rerun with an effort sweep from `high`.